REVIEW.md is the file of review instructions in anthropics/anthropic-cli, the GitHub repository of `ant`, the official CLI for the Claude Platform. It gives code reviewers two kinds of lists: issues to report as Important, as well as functional bugs, and issues not to report. A generator writes most of the file. The exception is the part headed "This repository's own rules", which holds the rules for reviewing the repository's hand-written code. A change anywhere else in REVIEW.md belongs in the generator.